**Q: Why does Claude put the filename in odd square brackets after it creates a listener in the email-agent demo?**

That is a reference format required by the listener-creator skill in the email-agent demo, part of Anthropic's claude-agent-sdk-demos repository. After writing a listener (a TypeScript file that reacts to email events), Claude is told to present it in markdown with the notation `[listener:filename.ts]` so the UI can easily parse and link it. A bulleted list of what the listener will do comes next. The skill's example output is:

```markdown
Created listener: [listener:boss-urgent-watcher.ts]

This listener will:
- Monitor emails from boss@company.com
- Use AI to detect urgent emails (not just keywords)
- Send high-priority notifications for truly urgent emails
- Star emails that require immediate action
```